**Listing connector request blocks**

Connector request blocks are read through two paths in the Connectors API, the Admin API beta for Claude Enterprise organizations without HIPAA readiness enabled. `GET /v1/organizations/connector_request_blocks` and `GET /v1/organizations/connector_request_blocks/{directory_connector_id}` both return connectors that the organization has blocked from requests. The path variable is the block's `directory_connector.id`.

```bash
curl --fail-with-body -sS \
  "https://api.anthropic.com/v1/organizations/connector_request_blocks" \
  -H "x-api-key: $ANTHROPIC_COMPLIANCE_ACCESS_KEY" \
  -H "anthropic-version: 2026-10-21" \
  -H "anthropic-beta: ce-connectors-2026-09-16"
```